The provenance footer is required at the end of every answer by Anthropic's warehouse skill skeleton for Claude (June 3, 2026). It has five fields: the source type, a confidence tier, the reviewer and review round, the max date in the data, and the owning team. The template, with placeholders, reads:

```
> **Source:** [semantic layer | governed table | raw exploration] ·
> **Confidence:** [tier] · **Reviewed:** [reviewer ✓, round N] ·
> **Freshness:** [max date in the data] · **Owner:** [owning team]
```